Aisha has installed the Zoom plugin for Claude and sees many skills in it. As the lone developer at a recruiting firm, she wants a Linux program that attends and records the team's weekly calls, and she would like to know which parts she actually needs.

The plugin's Meeting SDK Bot (Linux) guide lists two required skills, each covering a different half of the job:

| Skill | Purpose |
|---|---|
| `zoom-rest-api` | Get the meeting schedule and retrieve the OBF token |
| `zoom-meeting-sdk` (Linux) | Join the meeting, control recording and access raw media |

The OBF token lets the bot join "on behalf of" a Zoom user. The split follows the timeline of the bot: `zoom-rest-api` covers the calls made before joining, and `zoom-meeting-sdk` covers entering the meeting and working with its audio and video.